A partner who leads business development at a buyout fund wants cold emails to founders to be written only after someone has checked whether a colleague already knows the company. He asks what Claude is actually told to do when his team runs the deal-finding command.

The command is `/source`, from the private-equity plugin in Anthropic's anthropics/financial-services repository on GitHub. It instructs Claude to load a skill named `deal-sourcing` and run a sourcing pipeline with three steps:

1. Discover target companies.
2. Check the CRM, the firm's customer relationship management system, for existing relationships.
3. Draft personalized founder outreach emails.

The CRM check is listed after discovery and before drafting, which is the order the partner wants. The emails are drafts: the repository says every output is staged for human sign-off and that users are responsible for verifying outputs.